A wedding-planning concierge on Claude Opus 5 spends most of a long chat on quick questions. When a couple asks for a seating chart with dozens of constraints, the developer wants more effort from that point on without losing the cached conversation.

Per-message effort changes fit this case. They entered beta on the Claude API on September 1, 2026 for Claude Fable 5.1, Claude Mythos 5.1, and Claude Opus 5. The request includes the `mid-conversation-output-config-2026-07-01` beta header. Inside `messages`, the app adds a `role: "system"` message that carries `output_config.effort`. The new effort applies to later turns, and the prompt cache is preserved.

If the concierge runs on Google Cloud, the same approach works: on September 3, 2026, the beta became available there for the same three models with the same header.